**An unplanned upgrade to the latest agent version**

Moving to an agent's latest version is what happens to a coordinator's list entry when an update says nothing about which version it should use. Imagine resending a coordinator's agents to change one of them and identifying the rest without that detail: all of those end up on their latest versions. The behavior applies to Claude Managed Agents on Amazon Bedrock, currently in beta, where updating a coordinator replaces its agent list. To prevent it, carry over each untouched entry's `version` field, which C# and Go call `Version`.